Mei wrote suggestion rules for several plugins late on a Friday and suspects typos. In one entry she typed `fileRead` for `filesRead`. In another she pasted `https://registry.terraform.io/` as a hostname, and in a third she set `relevance` to a plain string.

Claude Code's `claude plugin validate` command catches all three in her `marketplace.json`:

```bash
claude plugin validate ./my-marketplace
```

An unknown key under `relevance` or `relevance.signals`, such as her misspelling, is reported as a warning. Reading that warning is worthwhile, since unknown fields are ignored at load time. A `relevance` value that isn't an object gets flagged. A `signals.hosts` entry containing a scheme, port, or path is rejected, because `hosts` takes bare lowercase hostnames seen in URLs in Bash commands. Mei corrects that one to:

```json
"hosts": ["registry.terraform.io"]
```